**Retries in an eval runner: scoring and cost**

Some eval runners re-attempt a case that failed. For a team hill-climbing a Claude-powered app, that is, changing the app round after round to move its score on a fixed eval, this behavior affects both the score and the cost figures.

A hill-climbing run must store, per case, the whole transcript, the `model` value, the `usage` token counts (input, output and cache) and the grade dict produced by the grader. One overall score for the run does not satisfy this. Once a case can have several attempts, each of those stored items could come from any of them, so the first question for a retrying runner is which attempt's grade, transcript and usage are written to the results.

The `/claude-api hillclimb` flow scores strictly per attempt by default. Take a case that fails on attempt one and passes on attempt two: it counts as a fail. The app's developer may choose another rule, but that is a decision they make, not something to inherit from the runner's behavior.

The second question concerns cost. If the runner records `usage` for the final attempt alone, the earlier attempt in the example vanishes from the totals. Retry attempts must show up in cost accounting and must not be silently absorbed.

Both questions belong before the first round. A runner can finish without errors and still report misleading numbers, and climbing on such a measurement is worse than not climbing at all. The team improves an artifact of the measurement, declares victory, and ships nothing of value.